Twenty is the highest number of tools that one request can mark with `strict: true` when the model is Claude Mythos Preview or has a version number of 5.5 or lower, like Claude Haiku 5.5. Only strict tools are counted, so a request with 20 strict tools plus several non-strict ones stays within this particular maximum. In the structured outputs complexity limits, this value is called strict tools per request.